`.take bad`, `.take good` and `.take info` are the three classes that Anthropic's session-report skill for Claude Code uses on the one-line findings in its HTML usage report. `.take bad` marks waste or anomalies and appears in red. `.take good` marks healthy signals and appears in green. `.take info` marks neutral facts and appears in blue. The class is set on the finding's outer div, as in `<div class="take bad">`.